**When waiting longer never helps**

Late in the month, the chat tutor in a language-learning app stops replying. The logs show HTTP 429 from the Claude API on every call. The developer lengthens the delay between attempts, then lengthens it again, and each attempt still fails. None of the responses carries a `retry-after` header.

That pattern matches a monthly spend cap. The Claude API returns a 429 `rate_limit_error` when an organization reaches the monthly spend cap of its usage tier, as well as when it sends too much traffic in a minute. The two cases need different handling. An ordinary rate-limit 429 can be retried. A spend-cap 429 has no `retry-after` header, and retries keep failing until access resumes.

The tutor's backoff loop cannot clear this error, so the app should stop retrying, alert the team and tell learners that the tutor is unavailable.